Picture a freight brokerage whose agents draft rate sheets on disk and send quotes to carriers through a tool. The team is about to put the database back to Thursday's backup and wants to know what happens to work that started later or never finished.

A database restore in self-hosted Claude Managed Agents affects that work in two ways. First, sessions created since the backup lose their `/workspace` files unless the files are copied, so any rate sheet from a newer session has to be copied out to survive. Second, unfinished turns run again, and their tool calls can repeat. A quote that a turn already sent could go to the carrier a second time.

The brokerage should plan the file copy as part of the restore and check which of its tools would cause trouble if called twice.